A system prompt line steers Claude's adaptive thinking on every turn of a conversation on Claude Platform. Add one when the effort level you chose still leaves Claude thinking too little or too much. To ask for more thinking:

```text
This task involves multistep reasoning. Think carefully before responding.
```

To ask for less:

```text
Thinking adds latency and should only be used when it will meaningfully improve answer quality, typically for problems that require multistep reasoning. When in doubt, respond directly.
```